**The Mode dropdown: two failure policies and one rollout tool**

**Mode** is a dropdown menu under **Failure handling** on the Claude Enterprise Inference hooks settings page. It lists three options:

* **Block the request** fails closed: inference stops when the AI security server, which supplies allow or deny verdicts, can't deliver one.
* **Allow the request** fails open: the request proceeds to the model without inspection.
* **Shadow mode** is a rollout tool and doesn't count as a failure policy, even though it appears in the same menu.